For a Claude.ai user starting out with Skills (custom instructions for Claude) in November 2025, the first steps were to turn the feature on under Settings → Features and to set up a first project at claude.ai/projects. At that time each user's Skills were individual to that user, and management and sharing across a whole organization were described as coming soon. Both the steps and the status were given in Anthropic's article "How to create Skills: Key steps, limitations, and examples," dated November 19, 2025.